**I'm splitting a huge codebase audit into chunks. Should each chunk get its own Claude Opus 5.5 session, or should one model coordinate cheaper subagents?**

Splitting is the right move for anything larger than one context window: use one session or one subagent per part. On Anthropic's internal defect-search benchmark, the coordinated version was cheaper. Claude Opus 5.5 orchestrating Claude Sonnet 5.5 subagents scored about the same as one Claude Opus 5.5 session per part at its default effort, and cost roughly a third less. Upgrading the coordinator didn't help there: putting Claude Fable 5.2 in the orchestrator role instead of Claude Opus 5.5 raised cost by 19% with about the same score. You can build the subagent version with multiagent orchestration in Claude Managed Agents.